**Configured rows and effective rows in the Spend Limits API**

The Spend Limits API, available to Claude Enterprise organizations only, describes a member's monthly cap in two ways. A *configured row* is a spend limit stored at one scope: a user, a seat tier, a group, or the organization. An *effective row* is the limit that actually applies to a member, and its `spend_limit_id` field points at a configured row.

Following that pointer takes `GET /v1/organizations/spend_limits/{spend_limit_id}` and an Enterprise Admin API key with the `read:spend_limits` scope. In the Python SDK:

```python
client = anthropic.Anthropic()

spend_limit = client.beta.organization.spend_limits.retrieve(
    "spl_01XyZaBcDeFgHiJkLmNoPq"
)
print(spend_limit.id, spend_limit.amount or "none")
```

The fallback to `"none"` is there because `amount` is nullable. A null on a configured row says only that no number has been set. Whether the member is unlimited or held to the plan's included usage is answered by the effective row, where `null` means unlimited and `"0"` means included usage only.

Write access is narrower than the list of scopes. `POST /v1/organizations/spend_limits` accepts `scope.type: "user"` and nothing else, and `DELETE /v1/organizations/spend_limits/{spend_limit_id}` cannot remove a seat-tier, group, or organization-level row. Administrators configure those defaults in claude.ai settings.

What the delete endpoint does remove is a per-user override. After `client.beta.organization.spend_limits.delete("spl_...")`, the member falls back to any seat-tier, group, or organization default that they inherit. The call needs the `write:spend_limits` scope, takes the ID of the spend limit, and returns that `id` in its response.